**My backoff logic made Claude API authentication worse. The first token exchange succeeds, then every repeat attempt gets rejected. The JWT is still in date, so what gives?**

Being in date isn't enough. Workload Identity Federation (WIF) trades a signed JWT from your identity provider for a short-lived Anthropic access token, and by default a JWT that carries a `jti` claim is good for exactly one of those trades. A second exchange with the same JWT is refused with the reason `jti_reused`. Retry loops that resend a cached JWT are the usual culprit. Since your workload fetches its own tokens, move the call to your identity provider inside the loop, so that each exchange attempt presents a newly minted JWT.